**Q: My webhook handler always fetches the resource after an event, as recommended for Managed Agents. What should it do for deletes?**

Skip the fetch. Fetching on receipt is the normal pattern because Claude Managed Agents payloads carry only the event type and resource IDs, but after a deletion no object is left to retrieve. Treat the event itself as final for these seven `data.type` values:

- `session.deleted`
- `vault.deleted`
- `vault_credential.deleted`
- `agent.deleted`
- `deployment.deleted`
- `environment.deleted`
- `memory_store.deleted`

Use the ID in the payload to mark your local record as deleted, then return a 2xx. Delivery order isn't guaranteed, so a `.deleted` event can arrive before the `.archived` event for the same resource. Don't let that late `.archived` overwrite the deleted state.